**After an idle stretch, will the next reply be as fast as a normal cached turn if I use the longer cache lifetime?**

It was in Anthropic's August 2026 measurements. On a 20-issue triage job run through the Messages API with pauses inserted before turns, the turn following a pause kept its warm-cache latency on the 1-hour prompt cache setting. Warm-cache latency is the response time of a request that reads its context from the cache.

This latency result was reported for Claude Sonnet 5 and Claude Opus 5. For those two models, response time after a pause is a reason to consider the 1-hour duration, alongside the cost comparison with the 5-minute duration.